**Q: Why does the legal-builder-hub setup want to know whether I'm using skills just for myself or across the firm?**

That answer determines your license defaults. The `cold-start-interview` skill in `legal-builder-hub` (anthropics/claude-for-legal) calls it the deployment context and offers three choices: Personal (just for yourself), Firm-internal (shared across your firm), or Product-embedding (embedded in a product or service you ship to others). It records the answer in the profile under `## Sources I trust` in this form:

```
Deployment context: [personal | firm-internal | product-embedding]
```

The deployment context then seeds the `licenses:` list in `allowlist.yaml`. That list has a direct effect on installs, because `/legal-builder-hub:skill-installer` refuses to fetch any skill under a license that is not on it.